**Q: After MongoDB returns matching articles, what does the Claude RAG cookbook hand to the model? The raw documents?**

It passes one human-readable string. In the March 2024 Claude Cookbook tutorial "How to build a RAG system using Claude and MongoDB", the Python function `handle_user_query(query, collection)` loops over the vector search results, held in `get_knowledge`, and appends one newline-terminated entry per result:

```python
search_result = ""
for result in get_knowledge:
    search_result += (
        f"Title: {result.get('title', 'N/A')}, "
        f"Company Name: {result.get('companyName', 'N/A')}, "
        f"Company URL: {result.get('companyUrl', 'N/A')}, "
        f"Date Published: {result.get('published_at', 'N/A')}, "
        f"Article URL: {result.get('url', 'N/A')}, "
        f"Description: {result.get('description', 'N/A')}, \n"
    )
```

Six fields are included for each article. Because each is read with `result.get(field, 'N/A')`, a missing field appears as `N/A` in the context string.